**I thought closing or refreshing the Inspector tab kills my stdio server immediately, but the process was still running. Is that a leak?**

That's expected for a short while. The MCP Inspector's web backend holds each connection open as a session, and a session can outlive the browser tab that opened it. After a tab closes or reloads, the backend keeps the session for 60 seconds. That window lets a page reload or an OAuth redirect pick the same session back up. If nothing reclaims it, the backend then closes the session, and a stdio server process ends along with it.